A moderator on a multiplayer game server rejects Claude's proposal to ban a player, and the player is banned anyway. The C# developer had caught the request in the SDK's loop and sent back his own refusal with `runner.PushMessages(...)`.

That technique is a take-over: denying a call from the loop of the Claude SDK tool runner (beta) by sending the assistant message and the `tool_result` blocks yourself. In C# it does not stop the function. Python behaves the same way, since the function still runs after `runner.append_messages(message, tool_results)`. Go has no take-over at all, because `AppendMessages` doesn't take over.

In these three SDKs the approval gate belongs inside the tool function. For C#, check the moderator's answer in the tool's `Run` and return a "user declined" result without banning. In Go, gate in the tool's handler. A manual loop is the recommended alternative for human approval.